While testing a code-review bot, a developer notices something alarming. The bot ran a shell command that rewrote a style-guide file that was supposed to be protected, and the command succeeded. Has the team's shared guide been corrupted?

It hasn't. The bot runs on Claude Managed Agents (beta) in a self-hosted sandbox, and the guide lives in a memory store, a set of memories mounted as files, attached with `access: "read_only"`. Only the `write` and `edit` tools refuse changes in that directory. Changes made through `bash`, through a custom tool, or through an MCP server that you serve from the sandbox are not blocked locally. They never reach the store, though, because the worker, the process that downloads and syncs stores, uploads nothing from a read-only directory. The edit exists only in that sandbox's local copy of the file.